**Download limits for an `archive` plugin source in Claude Code**

For a marketplace entry with an `archive` source, Claude Code downloads the plugin as a zip from your server at install. The download fails past these limits:

- **Size**: 256 MiB at most
- **Server response time**: 120 seconds
- **Redirects**: no more than five

Every redirect target must use `https://`, and none may point at a loopback, link-local or cloud-metadata host.